The earnings command in the equity-research plugin of Anthropic's anthropics/financial-services repository calls for 8-12 charts, all embedded in the earnings update report. The chart types it lists are quarterly revenue progression, quarterly EPS (earnings per share) progression, margin trends, revenue by segment, a beat/miss summary, estimate revisions, and valuation charts.